**`read:org_audit` successor on admin.claude.com: is there a one-to-one scope?**

It takes four scopes rather than one. When a key created under Centralized Management, which works across all organizations under your Claude parent organization, replaces a key that has `read:org_audit`, select these instead:

- `read:compliance_activities`
- `read:compliance_user_data`
- `read:compliance_org_data`
- `read:rbac_groups`

Members, invites, and custom roles need an additional step. If your program reads any of those, also create a key with the `read:members` scope in each organization. The cross-organization key is created at https://admin.claude.com/api-keys, and Compliance API scopes there require a parent organization owner.